The variables `PROXY_IMAGE` and `TUNNEL_CLIENT_IMAGE` belong in `.env` on a Docker Compose deployment of the Claude Enterprise MCP tunnel stack. Setting them makes the deployment run the images that you copied to your own registry. This is the last of three steps, after verifying the release at the public addresses and copying it by digest.

```
PROXY_IMAGE=<your-copy>
TUNNEL_CLIENT_IMAGE=<your-copy>
```

Helm deployments use chart values for the same purpose. Remember to copy the new images before each upgrade.